**Q: I've shipped the participant side with Zoom's Meeting SDK React Native wrapper and am now building the host side. My understanding is that initialization stays the same and the ZAK only shows up for hosts. Correct?**

Correct on both points. The Zoom plugin for Claude, in Anthropic's knowledge-work-plugins GitHub repository, gives the host start flow as:

```
initSDK(jwtToken)
startMeeting(zoomAccessToken=ZAK, meetingNumber)
```

Your participant flow is `initSDK(jwtToken)` followed by `joinMeeting(meetingNumber, password)`. Both flows open with `initSDK(jwtToken)`, where `jwtToken` is the Meeting SDK JWT used for SDK authorization. They differ in the second call. The host flow uses `startMeeting` and passes a ZAK token, the token for a host start, as `zoomAccessToken`. No ZAK token appears in the participant flow.